# Design note: global flags placed before `remote-control` in Claude Code

## Background

A Claude Code command line can carry global flags, which belong to `claude` itself, followed by a verb such as `remote-control`. That verb starts the Remote Control server, and the server starts sessions. Anything written before the verb never reaches those sessions, so Claude Code has to decide whether to drop such a flag or stop.

## Flags that restrict or configure sessions

Claude Code stops. Examples are `--settings`, `--setting-sources`, `--permission-mode`, `--disallowed-tools`, and `--mcp-config`. The error identifies the flag and states that it "is not carried over to the sessions Remote Control starts, so Remote Control refuses to start rather than drop it".

```bash
claude --settings ./rc-settings.json remote-control   # refused
```

## Flags that are harmless to drop

Claude Code ignores these, and Remote Control starts. The group includes `--verbose`, `--model`, and a `--session-id` or `--plugin-dir` injected by a wrapper, meaning a program that launches Claude Code.

```bash
claude --verbose remote-control   # starts; --verbose is ignored
```

## Flags not yet recognized as harmless

The default for these is refusal. One consequence is that a global flag added in a newer release can show up in the "not carried over" error until a later release marks it harmless.

## Earlier behavior

Releases before v2.1.248 handled this command shape differently. When a global flag came first, `claude remote-control` didn't accept its own flags, and the command failed with an `unknown option` error.